# Decision guide: what to do next with a budget scenario chart in Claude

Suppose that Claude, in a chat in the Claude app, has drawn your budget scenarios as stacked bars with a toggle between dollars and percentages. The next move depends on the question you are trying to answer.

**"What actually gets smaller?"** Set the toggle to dollars. That view shows which parts of the budget lose money.

**"Are we becoming a different organization, or only a smaller one?"** Switch to percentages. If the splits look alike across scenarios, the organization is shrinking proportionally. If they differ, its balance is shifting.

**"What if the loss doesn't come all at once?"** Neither view of a single year answers this, so ask Claude to stretch one scenario over time. If Scenario A is the case where a grant disappears, you could write:

> What if the grant doesn't drop all at once? Say we lose half in year one and the rest in year two. Redraw Scenario A across two years and tell me if that changes the read.

A taper, which is a loss phased over more than one year, has a different profile from a one-time cut. Seeing it drawn can change your view of what is survivable.

**"What do I say to the board?"** Ask Claude for the board-ready version, with one sentence for each scenario. Specify that the sentence should express the real tradeoff and leave the figures aside, so that you walk in with talking points you can say aloud.